Ending "Skip all approvals" mode in tasks that users already have open in Claude Desktop on 3P (third-party mode) takes a written value of `false`. The mode, in which Claude works in tasks without asking for approval, is also switched off when Claude Code's managed settings ban bypass mode or when `disableBypassPermissionsMode` is on. The key that allows the mode, and the one that receives that `false`, is `skipApprovalsEnabled`, supported since version 20.3155.0.